**`dry-run.yaml` before `install-agent-sandbox.sh --replace`**

`dry-run.yaml` tests an Agent Sandbox controller replacement for self-hosted Claude Managed Agents sandboxes. Save the manifest from the address that the script's `--help` prints, and replace its controller image with the digest-carrying one from `--help`, or with your `--image` copy followed by `@` and that digest. This command changes nothing:

```sh
kubectl --context CONTEXT apply --server-side --dry-run=server -f dry-run.yaml
```

If the cluster refuses an object, do not use `--replace`, which would stop part way. A line beginning `Warning: failed to migrate` is no refusal, and a namespace-not-found error is expected after a first run that stopped part way.